Getting a team's existing oncall memory into a new incident or alerts channel in Slack takes no request. The load happens on Claude's first contact with the channel: when it is invited, when it is first @-mentioned, or when the channel has just been created. Anyone who wants to ask for it explicitly can post:

```
@Claude load the oncall setup here
```

Both routes run the same skill of the claude-tag-oncall plugin, `incident-init`.